**Should my model router check for `search_result` support?**

*Our gateway sends requests to different Claude models, including `claude-opus-5-6`, `claude-sonnet-4-6` and `claude-haiku-5-5`. I was about to write an allowlist so requests with search results only reach capable models. Worth it?*

Skip the allowlist. Search result content blocks, which let Claude cite your own content using the source and title you provide, are available on every model, the three you named included. Nothing about sending `search_result` blocks forces a particular model choice. The differences worth coding for lie between products. The Messages API accepts the blocks in a tool result or a user message, whereas Managed Agents takes them only in tool results and is listed for this feature on fewer platforms.